**Comparing job tracking across QuickDesign CLI commands**

Image generation, video generation, video upscaling and subtitling in the QuickDesign CLI (`@quickdesign/cli`) all run as jobs. Each start command accepts `--wait` to poll and `-o path` to save the output, but the follow-up commands differ.

| Job | One-shot check | Resume polling | List past jobs |
| --- | --- | --- | --- |
| Image | `image status <requestId>` | `image wait <requestId>` | `image history` |
| Video | `video status <provider> <jobId>` | `video wait <provider> <jobId>` | `video history <provider>` |
| Upscale | `video upscale-status <jobId>` | `video upscale-wait <jobId>` | `video upscale-history` |
| Subtitle | `video subtitle-status <jobId>` | none listed | `video subtitle-history` |

Image jobs begin with `quickdesign image generate --prompt …` and are identified by a request ID. The image group adds `image result <requestId>`, which fetches a finished result, and `image models`, which lists the available image models.

Generated videos are the only jobs here whose tracking commands need the provider name as an argument. `video wait` has a default timeout of 30 minutes, adjustable with `--timeout`, and downloads the result when given `-o path`.

Upscaling names its provider once, at the start: `video upscale --video <url> --provider <topaz|bytedance>`, with an optional `--factor`. Afterwards the job ID is enough.

Subtitling, started with `video subtitle <video>`, burns karaoke-style automatic captions into the file using ElevenLabs ASR (automatic speech recognition) and libass. The CLI's README puts the cost at about $0.03 per minute. Local files are uploaded to R2 automatically. `--style` selects `default`, `tiktok`, `minimal`, `karaoke` or `reels-pop`, and the default preset is Montserrat 65px bold, 5 words per line, positioned at the bottom with a yellow highlight.